A customer success manager preparing a quarterly business review is asked whether the reps' work started certain deals or merely touched them. The roi-attribution skill in the partner-built Common Room plugin answers through path A, its domain-matching route, with three outcomes.

An opportunity is **sourced** when a successful action of the agreed sourcing kind happened on the company's domain before the opportunity was created and within the agreed lookback period. It is **influenced** when any action came before close. Anything else is not attributed.

These labels are account-level: the deal is at a company the rep acted on, but it did not necessarily come from those contacts. Claude can upgrade a match to contact-level by checking who is on the opportunity. If a contact the rep acted on, identified by `recordId`, is there, Claude says so, since that is the strongest evidence path A gives.